A freelance grant writer who serves several literacy and youth programs is comparing research aids. Before adding anything to Claude, he wants an exact inventory of the functions it offers, so he can note them in his comparison sheet.

The Claude marketplace page for the Kindora Funder Discovery plugin, which helps nonprofit leaders find funders, provides that inventory under the heading "Tools." It names eight:

```
search_funders
get_funder_profile
get_990_summary
get_foundation_grants
get_ntee_codes
get_funder_stats
list_tools
health_check
```

One name begins with `search_`, five begin with `get_`, and the last two are `list_tools` and `health_check`. The same listing says the plugin lets users search more than 168,000 foundations, analyze giving patterns and explore millions of grant records directly from Claude. The grant writer can copy all eight names into his sheet and use "Add to Claude" if he chooses the plugin.